A former teacher, now building a Claude Code plugin that reviews lesson plans, worries about cheating. Her scoring rubrics sit in the same folder tree as the plugin, and she has started moving them elsewhere before each test so that Claude can't peek at the answers.

She can stop moving them. In `claude plugin eval` (Claude Code v2.1.269 or later), the case definitions are hidden from the agent under test, the Claude session being scored. A run can't read the eval directory, which is `evals/` unless she configured another. Claude therefore can't see the case definition's prompt, its graders, or sibling cases there.

The protection applies to the agent. Hooks and real MCP servers run outside the agent's sandbox and could modify the files the graders read, so scores are advisory if someone else wrote part of the plugin or real servers were started.